Versori Skills follows what its maker, Versori, calls "a research-first approach that grounds code generation in gathered API documentation." In other words, the code that Claude generates with the plugin is based on API documentation that has been collected. The plugin is listed in the Claude marketplace on claude.com and supplies skills for building data integrations with the Versori platform and the versori-run SDK.